Some work takes several steps to finish, such as preparing a report, a spreadsheet, or a presentation. An individual can delegate that kind of job to Claude, which continues working on it in the background. Handing off longer, multi-step tasks in this way is a benefit included with the Claude Ultra plan.